# Security review transcript: why does a Claude role need AWS STS permissions?

A reviewer examined a role that calls Claude Platform on AWS, the Anthropic-operated Claude service accessed through an AWS account.

**Reviewer:** This role sends inference requests. What are `sts:GetWebIdentityToken` and `sts:TagGetWebIdentityToken` doing in its policy?

**Owner:** The gateway asks AWS STS for a JWT while acting as the calling principal, then forwards the token to Anthropic. Because the STS call runs under our identity, our identity has to be allowed to make it. Every caller needs both actions, whether it signs with SigV4 or presents an API key.

**Reviewer:** The analytics role has no STS statements and it works.

**Owner:** It uses the AWS managed policy `AnthropicReadOnlyAccess`. That policy, `AnthropicFullAccess` and `AnthropicLimitedAccess` already include both actions, and administrator access does too. Ours is a custom policy, so we spell them out.

**Reviewer:** A token permission on `"*"` looks broad.

**Owner:** It is limited by conditions, the way those managed policies limit it:

```json
{
  "Effect": "Allow",
  "Action": "sts:GetWebIdentityToken",
  "Resource": "*",
  "Condition": {
    "ForAnyValue:StringEquals": {
      "sts:IdentityTokenAudience": [
        "https://api.anthropic.com",
        "https://platform.claude.com"
      ]
    },
    "StringEquals": {
      "aws:CalledViaLast": "aws-external-anthropic.amazonaws.com"
    }
  }
}
```

The `aws:CalledViaLast` test means the gateway must be the one making the call. The `sts:IdentityTokenAudience` test means the token must name `https://api.anthropic.com` or `https://platform.claude.com`.

**Reviewer:** And the tagging action?

**Owner:** Following Anthropic's example policy, `sts:TagGetWebIdentityToken` is allowed on `"*"` in a different statement that has no condition.